**Q: Claude apps gateway, `mantle` upstream, role lives in a different AWS account. Possible?**

Yes. Claude Code 2.1.318 (November 4, 2026) added `assume_role` on `mantle` upstreams of the Claude apps gateway. The release named two purposes for it. The first is your case: using a role that belongs to another AWS account. The second is per-developer AWS cost attribution, for teams that want AWS costs traced to individual developers.

The addition in that release was specific to upstreams of the `mantle` kind, so `assume_role` goes on the `mantle` upstream that should use the role.